# The anatomy of a request in a Message Batch

A Message Batch is a set of requests sent to the Claude API together. Each one costs half as much as a standard request, a 50% reduction, and in return the replies can take up to 24 hours and come back in any order. That last property explains why a batched request has two required parts.

## `custom_id`

Because position says nothing about which reply belongs to which request, every request carries a label that you choose, and its result comes back bearing the same label. Any value is accepted if it meets three rules:

- No other request in the batch uses it.
- Its length is from 1 to 64 characters.
- It contains only letters, numbers, hyphens and underscores.

By these rules `tkt-20931` is valid, while `tkt 20931` and `tkt/20931` aren't, because of the space and the slash. When the items being processed already have IDs that fit, reusing them is simplest: a summary labeled `tkt-20931` points straight to its support ticket.

## `params`

The second part is the request itself. It holds the same fields that go to `client.messages.create()` in the Python SDK, for example `model`, `max_tokens` and `messages`.

Some fields don't carry over, however. Batches don't support `stream`, and a request that includes it comes back with the result type `errored` and the error type `invalid_request_error`. A request with no `max_tokens` fails in the same way. This error type signals that the request's format or content isn't valid, so the request has to be fixed before it is sent again. Resending means adding it to a new batch.